**Chatbots that can only speak through a tool**

Consider a bot built on the Claude API that reaches its users solely by SMS, with a tool doing the sending. Such a bot should never answer outside a tool call, yet it may have several tools and need the freedom to select the right one. That pairing of a mandatory call and an open choice is what the `any` type of the `tool_choice` parameter provides, written in Python as `tool_choice={"type": "any"}`. The bot needs a model that permits forced tool choice, such as Claude Haiku 5.5, because Claude Opus 5.5, Claude Sonnet 5.5 and Claude Fable 5.1 respond with a 400.